Pasting a wide markdown table into chat each round has become a chore for the developer of a Claude-based fitness-class scheduler bot, and his reviewer keeps re-sorting it by hand and asking to see what was edited.

If the full report viewer is available, the Claude API eval hill-climbing loop (`/claude-api hillclimb`) makes the paste unnecessary. The viewer's Summary tab is exactly the per-round status table, except that it is sortable and the diff drawer, which shows a round's change, is one click away. The round's one-line headline is followed by a pointer to the tab instead of the table:

```
report.html#tab=summary
```

This substitution holds only for the full viewer. The lite report shows just the primary metric, so there the table is still pasted. The table is written to `narrative.md` in both cases.